In some organizations, even an Owner has no way to enable Claude Code Remote Control, which connects a phone or browser to a session running on a user's machine. Members there get the error "Remote Control is disabled by your organization's policy". To identify this situation, an Owner opens claude.ai/admin-settings/claude-code. If that page displays a Zero Data Retention banner, the feature is unavailable to the organization.